**Briefing: Who Governs Ask Aya**

**Subject.** Ask Aya is an AI support tool that the National Domestic Workers Alliance (NDWA) built on Claude. Its purpose is to put decades of organizing and rights knowledge in front of domestic workers when they need it, and the workers it serves also govern it. This briefing sets out how NDWA's leaders described that governance to Anthropic.

**Structure.** NDWA has three councils, one for each main sector of the domestic workforce: nannies, cleaners, and home care workers. Each council consists of elected representatives from workers across the country. All three participate in an AI working group, and they shape product decisions monthly.

**Selection.** Council members are elected from NDWA's membership, so a worker has to run for the seat in order to represent the broader group. The board of directors is likewise elected from the membership.

**Authority.** Co-founder and President Ai-jen Poo described the workers' power to refuse the technology altogether: "My bosses are all domestic workers, elected from our affiliates. If they say no AI, it's no AI."

**Scope of decisions.** According to Chief Strategy and Impact Officer Alistair Stephenson, workers help with four things:

1. They set the red lines.
2. They test the responses.
3. They shape the tone.
4. They decide whether the tool is useful in the real moments they face on the job.

**Timing of involvement.** Stephenson said that the councils are baked into NDWA's working cycles. He contrasted this with a more passive arrangement: "It's not a feedback afterthought, and it's not a group we send the PDF off to."